The head of a soil chemistry group hears that the desktop tool his students relied on has closed, and he starts listing replacements: one program for statistics, another for literature searches, a third for plots. He can keep all of it in one place, because Claude Science continues inside Claude. Once a user turns on Claude Science (beta) in Claude, they can still analyze data, connect to remote compute, search scientific databases, review the literature, and create reproducible figures.

His group is on the Team plan, which adds one possible step. On Team and Enterprise, an admin may need to turn on or allow Claude Science before members can use it. If his students can't turn it on themselves, he should ask the organization's admin. Claude Science in Claude is found at claude.ai/science.